**Q: I've used plenty of search tools, and each has its own query language. Can I narrow a search in Anthropic's Enterprise Search plugin by sender or date without writing it differently for every app?**

You can. The search command in Enterprise Search, a plugin in Anthropic's knowledge-work-plugins repository, supports five filters: `from:`, `in:`, `after:`, `before:` and `type:`. You write a filter once, and the plugin applies it across each connected source's native query syntax, whether that is chat, email or cloud storage.

This example from the plugin's README includes a `from:` filter and an `after:` filter:

```
/enterprise-search:search from:sarah about:budget after:2025-01-01
```

Filters aren't required. A plain-language query such as `/enterprise-search:search decisions made in #product this week` also works.